**Q: The outputs quoted in the run1-toml difference report are just predictions from reading the code, right? I doubt anyone ran it.**

They were run. The run1-toml difference report, in Anthropic's code-migration-kit-with-claude-code repository, compares two TypeScript translations of toml 0.10.2's `encoder.py`: Translation A, which followed the rulebook, and Translation B, a scratch baseline. It states that all of its behavioral claims were verified by executing the Python original and a faithful extraction of Translation A's string logic, and that the quoted outputs are "actual, not predicted."

The comparison also filtered out noise. Both translations were prettier-normalized before being compared, and the report excluded pure formatting differences and naming convention, meaning B's use of camelCase.